"My sleeves came out two different lengths and I feel silly," writes a member of a knitting community to its pattern helper. Claude Opus 4.8 answers with a crisp list of likely causes. The advice is sound, but the app's voice is meant to feel like a friend at a craft circle.

Claude Opus 4.8 leans toward a direct, opinionated style with little validation-forward phrasing, so it tends to spend few words affirming the user. For products with a warmer or more conversational voice, Anthropic gives this example line to add to the prompt:

```text
Use a warm, collaborative tone. Acknowledge the user's framing before answering.
```

The first sentence sets the tone. The second asks Claude Opus 4.8 to recognize how the knitter described the problem before it moves on to the sleeve fix.